One call per setting is too small a sample for choosing Claude's token spend. Repeating an identical prompt on Claude Opus 5.5, Anthropic recorded a run with 19 thinking tokens at the `high` level, fewer than the minimum of 77 seen at the lower `medium` level. A developer who looked only at that pair would get the ranking backwards. Run-to-run variation is why a Claude API effort sweep, a test of each effort level, should use many prompts and compare average counts.